**Claude Tag API: audience and access limits**

The Claude Tag API is a beta interface through which an organization's own systems change and audit settings for Claude Tag, the feature in which Claude answers Slack mentions in a thread. Its audience is Claude Enterprise organizations and nobody else. Requests carry the beta header `experimental-claude-tag-2026-10-21`, which the SDK and the `ant` CLI add automatically. One exception narrows access further: an Enterprise organization with a restricted compliance configuration, such as zero data retention, sends only `GET` and `DELETE`.